Negotiating from an exact redline and answering questions about clients, matters, and finances without switching tools are the stated aims of one listing for lawyers in the Claude marketplace. To reach them, the listing says, the product puts legal-grade document comparison and the firm's own knowledge inside Claude. The product making this claim is Litera, whose connector is available to current Litera customers.